**Exercise with solution: which tool calls can `clear_tool_uses_20250919` remove?**

*Setting.* A data agent on the Claude API uses tool result clearing (`clear_tool_uses_20250919`), a server-side strategy of the beta context editing feature. Its history holds four tool calls, oldest first:

1. A file read, answered with its result.
2. An export job run as an async tool. The application first answered it with `status: "running"`, and the job has since finished.
3. A search, answered with its result.
4. A second file read, answered with its result.

The conversation context has just grown past the configured threshold.

*Questions.* (a) In what order are results considered for clearing? (b) How many calls count for `keep`, or for a `trigger` expressed in `tool_uses`? (c) What changes if `clear_tool_inputs` is `true`?

*Solution (a).* Passing the threshold activates the strategy, and the API clears the oldest results in chronological order, leaving placeholder text for each so that Claude knows something was removed. Call 1 comes first. Call 2 is skipped, because a call answered with `status: "running"` is never cleared, and neither is any of its results, even after the call has ended. Call 3 is next in line.

*Solution (b).* Three. The strategy leaves the async call out of both counts, so only calls 1, 3 and 4 matter.

*Solution (c).* By default the strategy removes results and leaves the calls in place. With `clear_tool_inputs` set to `true`, the tool use parameters are cleared along with the results. Call 2 stays exempt, and its tokens remain in the prompt.